**Is there a session-stream option that includes subagent deltas?**

There is none. A Claude Managed Agents (beta) client can pass anything it likes to the session-level stream and will still receive live text only for the primary thread. That stream does give a condensed view of subagents, namely thread status transitions and cross-thread messages, but their in-progress text stays on their own thread streams. Following three subagents as they write means opening three thread streams with `event_deltas[]`. The rule is that previews are thread-scoped.